A hotel group has a linked Claude Enterprise (claude.ai) organization for each regional brand. Its developer is writing a stolen-phone runbook and plans to use a single credential, created whenever the first incident happens, to log staff out across all brands.

That plan needs two changes. An Enterprise Admin API key with the `write:members` scope works only in the organization where it was created. Each linked organization therefore needs its own key, and that organization's primary owner creates it. The keys are also best created before they are needed, so they are ready during an incident.

Reports usually arrive with an email address, while the beta endpoint `POST /v1/organizations/users/{user_id}/sign_out` takes a member ID. Selecting `read:members` alongside `write:members` lets the same key find the ID through the `email` filter on `GET /v1/organizations/users`.